**Glossary for Claude Tag API operators**

These terms come up when managing Claude in Slack through the Claude Tag API (beta, available to Claude Enterprise organizations only).

**Approved channel.** A channel where Claude is deliberately turned on. Approval means setting up the channel with `enabled` set to `true` (`Enabled` in C# and Go) and then attaching its Bundles without delay.

**Bundle.** A named set of access attached to a Slack channel. When the needed Bundles are attached right after setup, the first session has its tools.

**Clear.** To set a stored setting to `null` so that a channel or workspace inherits it again. Restricting Claude to approved channels ends with an audit that clears `enabled` on every workspace and every unapproved channel that stores `true`. With the default off, a channel that Claude is invited to later inherits it, and Claude stays off.

**Guest policy.** The setting for what Claude does while a Slack guest is present. A sync from version control that changes it can end running sessions, so look for this change beforehand.

**Reply mode.** The setting for how Claude takes part in a channel. It can't be cleared, and a request that clears a stored one returns `400`. A sync omits it unless the configuration declares one.

**Restricted runner pool.** An environment that only some members may use, chosen by an organization owner in claude.ai. If the API refuses the environment with `runner_pool_restricted` during a sync, resend the other settings and report the difference to an owner.